**spiffe-helper just writes the token file, so the Claude federation rule should describe my app process, correct?**

In the file-based setup, the identity belongs to spiffe-helper. It is the process that requests the JWT-SVID (the token carrying a SPIFFE ID) from the Idira Secure Workload Access (SWA) Agent, and SWA identifies spiffe-helper itself.

When you fill in the node group's SPIFFE ID template for your Workload Identity Federation rule, use the values for the place where spiffe-helper runs. On Kubernetes, that means the pod's namespace and its Kubernetes service account. The picture changes if you fetch the token in code with a token provider: the Claude rule must then match your workload's SPIFFE ID, which can differ from spiffe-helper's.